**Combining async tools with `thread`: does the in-flight call keep its own ZDR status?**

No. On the Claude Messages API, async tools (the wait tool, or tool results with `status: "running"`) add no storage of their own when used without a message thread, and in that setup they are eligible for zero data retention (ZDR).

Adding `thread` changes the picture. Message threads aren't ZDR eligible, and the thread's own retention applies to the whole conversation, running calls included. That retention means contents are held encrypted in memory and deleted no more than 1 hour after the thread's last use. Async tools are not HIPAA eligible in either setup.